**Q: My plan for finding a cheaper Claude setup: begin with the smallest model, move up only when quality fails. Sounds airtight to me. Is it?**

It has a blind spot. Picture your options as a grid of model tier against effort level, where each combination is a cell. In a bottom-up sweep, a quality failure is the only trigger for moving up. Suppose a lower tier passes your eval but costs a lot. Nothing tells you to escalate, so you stop there. The cell one tier up at low effort might be both cheaper and better, and you never test it. Because measured costs of adjacent Claude tiers overlap, that outcome is possible. Close the gap by adding one probe of the next tier up at low effort.